Graduation, in SEP-2133 (the Final Model Context Protocol extensions proposal created 2025-01-21), is the move of an experimental extension to official status. It goes through the standard SEP process on the Extensions Track, the SEP type for extension proposals. That SEP MAY point to the experimental repository and to reference implementations built during incubation as evidence that the extension is practical. Beginning as an experimental extension is encouraged, though an extension can become official without that stage.